Volunteers at a food bank keep getting sent back to the login screen when they try the inventory tool. Their tokens are valid but lack one permission, and Wen, who wrote the Model Context Protocol (MCP) server, refuses any token without it.

That permission is an OAuth scope, such as `mcp:tools`. Wen's server validates opaque tokens through token introspection, asking the authorization server about each one. Rejecting a token at that stage produces a `401`, and a `401` makes the client sign the user in again.

The fix is to stop rejecting tokens for a missing scope. Wen's verification code should accept the otherwise valid token and pass the `scope` values from the introspection response to the MCP SDK. The SDK answers a missing scope with a `403` challenge, which lets the client request the scope it needs.